**Why close-month Runs in a Fixed Order**

The close-month skill belongs to Anthropic's small-business plugin, kept in the GitHub repository anthropics/knowledge-work-plugins. It handles month-end as a chain of three other skills. The first, month-end-prep, reconciles the ledger against every connected payment processor and writes the profit-and-loss (P&L) narrative. The second, cash-flow-snapshot, refreshes the 30/60/90-day cash forecast from the newly closed numbers. The third, report-builder, publishes and distributes the close packet. The skill sums up its own design in one line: "The ordering is the product."

The chain rests on a ledger, which is mandatory. Any of MYOB, NetSuite, QuickBooks, Xero or Zoho Books will do, and the skill treats them as peers. Gusto, PayPal, Ramp, Shopify, Square and Stripe are used when they are connected, and statement or CSV uploads serve as the fallback.

The skill's argument for closing first concerns the quality of the forecast's inputs. A projection made from raw books carries forward each miscoded expense and each settlement that was never matched. Once the close is done, the history of payment timing is real and the floor of fixed costs is correct. Claude is instructed to give this reason in its output, and one line is enough.

A rule about authority follows from the same ordering. Step 1, month-end-prep, owns the numbers. No later link may recategorize a transaction or restate revenue, so the forecast and the published packet cite the closed books as they stand.